**Something looks off in our logs. We send Claude a huge cached document with each question, yet the API reports `input_tokens: 50`. Did it drop the document?**

The document was included. With prompt caching on the Claude API, `input_tokens` covers only the tokens that come after your last cache breakpoint. Cache reads and cache writes are reported in their own fields, and you add all three to get the full input:

```text
total_input_tokens = cache_read_input_tokens + cache_creation_input_tokens + input_tokens
```

Take a 200k-token cached document followed by a 50-token question. You see `input_tokens: 50`, while the total input is 200,050 tokens. Whenever content is cached, expect `input_tokens` to be typically much smaller than the total.